On Sofia's research software team, everyone knows which of two coding approaches the group prefers and which variables must be set before anything runs, but none of it is written down for Claude.

The templates of the claude-md-improver skill, in Anthropic's claude-md-management plugin, give both kinds of knowledge a place in CLAUDE.md, the file that holds project memory. The Code Style section documents project-specific coding conventions, including a preference over an alternative:

```markdown
## Code Style

- <convention>
- <convention>
- <preference over alternative>
```

The Environment section documents required environment variables, each with its purpose, followed by setup steps:

```markdown
## Environment

Required:
- `<VAR_NAME>` - <purpose>
- `<VAR_NAME>` - <purpose>

Setup:
- <setup step>
```

Sofia records the team's preferred approach on the last Code Style line, naming the alternative it replaces. Under Environment she lists each variable with what it is for, then the setup steps.